Lucía, a sales-systems analyst, is drafting the instructions that tell an AI agent how to log in to her team's service. Her working token is on the clipboard, and pasting it into the example request would be the quickest way to finish.

The contributing guidelines of anthropics/claude-tag-plugins rule that out. In that repository of @claude plugins, each plugin has a `SKILL.md`, the connection guide for its service. The file should describe how Claude should authenticate and how it should call the service's API. Credentials must be referenced as environment variables and never hardcoded.

Lucía therefore writes the name of an environment variable wherever the token is needed and leaves the real value out of the file. The repository's testing example shows such a variable: `GLEAN_API_TOKEN` is exported in the shell before a script runs.